Unit tests for a parking app's integration compare each failure from Claude Platform's Compliance API with an exact English sentence. The developer wonders how long those assertions will hold.

They rest on the weakest part of the response. The HTTP status codes and the `error.type` values are part of the API contract. Messages are stable enough to paste into a runbook, but they might be reworded over time. Tests and handlers should therefore match on the pair of status and type, such as 400 with `invalid_request_error`.

That pair is not always unique, because a few responses share both values. For those, look next at `error.details.error_code` when the response carries one; `api_key_not_restricted_to_organization` is an example of such a code. Only when no code is present does the message serve to tell the responses apart.